A session ID that comes from a browser cookie cannot be trusted when the server holds Anthropic credentials able to see every session in the workspace, because that value ends up as a path parameter in an API call. The road trip planner quickstart (anthropics/claude-quickstarts), a chat demo on Claude Managed Agents, guards against this by rejecting any ID that fails to resolve, was not created on its own planner agent, or is no longer live. The function that applies those three tests is `ownedSession()`, defined in `src/lib/client.ts`.